**Which threads count toward the per-session cap in Managed Agents, and which get a pass?**

A Claude Managed Agents session (beta) allows at most 25 child threads. Idle ones keep counting until you archive them. Two kinds are exempt: advisor threads, and the threads of a dynamic workflow run.

Exempt doesn't mean unlimited for workflow runs, which have server-set limits of their own. One run can have 64 threads working at once today, a number the API doesn't promise, and 1,000 threads over its life, which is not a hard ceiling since the count might still pass it. To free a slot under the 25, archive an idle child thread with `POST /v1/sessions/{sid}/threads/{tid}/archive`.